**Schema review: should my conversations table be keyed by model, so each Claude model gets only its own thinking blocks?**

No, store one history per conversation. Under preserved thinking in the Claude API, switching models mid-conversation means changing the model ID, say from `claude-sonnet-5-6` to `claude-opus-5-6`, and sending the same complete history with every thinking block still in it. Don't keep a history per model, and don't filter thinking out. The API already handles blocks the new model can't use: it drops them for that request, unbilled and without an error, and it never changes your messages. That leaves the blocks available when you return to a model that reads them. The one way a switch loses reasoning for good is your code deleting it.